Finance wants to know what it costs to reconcile one supplier invoice. The developer of the accounting agent, built on the Claude API, can only answer with tokens per day and price per token, and neither figure shows whether last month's tuning made a single invoice cheaper to process.

Anthropic's cookbook on cost optimization for the Claude API demonstrates the measure that answers the question: cost per task. The cookbook is a runnable notebook that applies cost levers to a working agent and shows cost per task after each step. It is at platform.claude.com/cookbook/cost-optimization-cost-optimization.

The developer can adopt the same measure by treating one reconciled invoice as one task and recording its cost after every change. The unit also serves when choosing or switching models, where Anthropic advises comparing on cost per completed task, not per token.